A graduate student on a Max plan turned off the setting that lets Anthropic use his data to improve models. Later, pleased with a Claude Code session on his thesis simulations, he rated it and chose Yes when asked to share the transcript. Now he worries that he has quietly reversed his earlier choice.

He has not. Responses to Claude Code's session quality survey, the "How is Claude doing this session?" prompt, do not impact a user's data training preferences. The same applies to session transcripts submitted in the follow-up after the rating. Neither the ratings nor those transcripts can be used to train Anthropic's AI models. His training setting stays as he left it and needs no repair. A transcript uploaded this way is retained for up to 6 months.